When sufficient reasonable cause leads to a study being temporarily suspended or prematurely terminated, the party that suspends or ends it gives written notice recording why. Authors fill in who receives that notice, with study participants, the investigator, the funding agency, the Investigational New Drug or Investigational Device Exemption sponsor and regulatory authorities suggested. Changes to the visit schedule are passed on to participants as applicable. This is sample wording, to be customized as needed, from Section 10.1.2 of the FDA protocol template in Anthropic's clinical-trial-protocol skill.